# Migration checklist: carrying an existing compaction setup over to message threads

An application that already uses threshold compaction (beta, automatic summarization at a token trigger) on plain Claude Messages API requests has several things to change before it adopts message threads, the append-only conversations that the API stores.

- [ ] **Platform.** Confirm that traffic runs on the Claude API, Claude Platform on AWS or Claude in Microsoft Foundry, the platforms where threads accept the compaction edit.

- [ ] **Edit shape.** A thread takes `compact_20260112` in a single form: `pause_after_compaction` is `true` and `instructions` is absent. Setting `trigger` is permitted. Anything else, including the bare `{"type": "compact_20260112"}`, returns a 400 error.

```json
{
  "type": "compact_20260112",
  "trigger": { "type": "input_tokens", "value": 100000 },
  "pause_after_compaction": true
}
```

- [ ] **Headers.** Add `message-threads-2026-08-12` next to `compact-2026-01-12`. Do not send `task-budgets-2026-03-13` on such a thread; a conversation that needs task budgets goes without `thread`.

- [ ] **Constant settings.** Send both headers and the edit from the create request onward. They are fixed fields of the thread, so remove any logic that enables compaction late or adjusts `trigger` per turn.

- [ ] **Handling the summary.** A plain conversation appends the response and goes on. A thread cannot: its earlier turns are not replaceable, and the API stores neither the response with the `compaction` block nor the messages that led to it. Continuing from that response's `id` gives a 404 error. Write a path that creates a new thread from the summary.

- [ ] **Async tools.** List the calls that might be in flight at the trigger. The new thread cannot receive the later results of a tool call that is still running.